Two entry points share one codebase at a wedding-speech drafting site: a blocking admin script and an async web server. Both call Claude through `.with_raw_response`, the Anthropic Python SDK property that returns the raw HTTP response, and the developer adding type hints needs to know what each one gets back.

The synchronous client returns an `APIResponse`. Its `.http_response` attribute holds the underlying `httpx2.Response`, from the HTTP library that the SDK uses. The async client returns an `AsyncAPIResponse`, and four of its methods must be awaited: `.parse()`, `.read()`, `.text()` and `.json()`.

```python
from anthropic import Anthropic

client = Anthropic()

response = client.messages.with_raw_response.create(
    max_tokens=1024,
    messages=[{"role": "user", "content": "Draft a toast for my sister."}],
    model="claude-opus-5-6",
)  # APIResponse
http_response = response.http_response  # httpx2.Response
message = response.parse()
```

In the web server, the last line becomes `message = await response.parse()`.